A car-rental company wants a page sent to its on-call engineer when a login that Claude uses from Slack becomes valid for different servers, but not when someone merely renames it. The first filter searched for `allowed_hosts` and never matched.

The Claude Tag event to watch in the Activity Feed is `ccr_agent_proxy_credential_updated`, and its `updated_fields` reports an `allowed_hosts` change under the name `host_constraint`. The other two names are unchanged: `display_name` for a rename and `auth` for an `auth` change.

```python
def hosts_changed(updated_fields):
    return "host_constraint" in updated_fields
```

Two gaps remain. An edit to `path_prefixes` alone doesn't record this event; it records only `ccr_agent_proxy_rule_updated`. Also, `updated_fields` is empty if the organization uses a customer-managed encryption key or couldn't be checked for one. The Claude Tag API is in beta, for Claude Enterprise organizations only.